Sana, a developer, has organized projects and skills in Claude Cowork and writes software with Claude Code. She would like to talk through her work in those tools and hear Claude reply.

Voice mode, the beta feature for two-way spoken conversation, is not offered in Claude Cowork or Claude Code. Both do provide dictation, which converts speech to text, so Sana can still speak her prompts there. For an exchange where Claude talks back, she starts voice mode in a chat on Claude Mobile, Claude Desktop or the web with the sound wave symbol. That conversation cannot reference the projects and skills she set up in Cowork, so she has to supply any needed details herself. She can type code or a URL mid-conversation without losing context.